Priya runs a build script that starts `claude -p --input-format stream-json` and feeds it messages through a pipe. One night the job dies with exit code 1, and stderr holds this text:

```text
Error: stream-json input carried over 256M characters with no newline. Each stream-json message must be a single newline-terminated JSON line: either the producer is not newline-terminating its messages, or one message exceeded this budget.
```

Claude Code is enforcing a size budget on stdin. In this input mode, once more than 268,435,456 characters arrive without a newline, it stops buffering, prints the error to stderr and exits with code 1. The message writes that number as `256M`.

Priya has two causes to check, and the message names both. Her script may not be ending its messages with newlines, or one message may be larger than the budget, since a single oversized message fails the same check.